**Q: I've connected several MCP servers to my Claude Agent SDK app. Do all their tools eat context on every request?**

Not by default. The Agent SDK has a feature called MCP tool search, which defers MCP tool schemas (the definitions that describe each tool) and loads them on demand.

The exception matters, though. If tool search is off, or if it has fallen back to upfront loading, which happens in certain configurations, each MCP server adds all of its tool schemas to every request. In that state, a few servers with many tools can use a significant amount of context before the agent has done any work. If context looks heavy from the start, check whether tool search is active.